A `TypeError` from `messages.stream()`, `beta.messages.stream()` or `messages.count_tokens()` in the `anthropic` Python SDK 1.x can come from passing a schema dict that 0.x tolerated. The argument at fault is `output_format`, which on those helpers no longer takes a dict. Three other places lost the parameter completely: batch params, `beta.messages.count_tokens()` and `beta.messages.create()`. The dict belongs in `output_config={"format": {...}}` in each case.